**Design note: server lifecycle for a general-purpose agent on MCP**

**Situation.** The agent is a Model Context Protocol (MCP) host with many configured servers, and nobody knows what a user will ask until the conversation starts. Dynamic server management, where servers are connected on demand and not at startup, suits general-purpose agents of this kind especially well.

**Startup.** Only a minimal set of always-on servers is connected. The rest are connected as needed.

**Connection by the model.** The model looks for a capability with `search_available_servers("CRM")`, which the host answers from its registry. A call to `enable_server("salesforce")` makes the host send `server/discover` for supported versions and capabilities and then `tools/list` for tool definitions.

**Connection by a skill.** An agent skill's file can declare which MCP servers it needs. The host leaves those servers unconnected until the skill is invoked.

**Disconnection.** The model calls `disable_server("salesforce")` when the task is complete, freeing context. Timing matters, because most providers cache the prompt prefix together with the `tools` array. Removing or adding definitions mid-conversation invalidates that cache, and the miss can cost more tokens than the removal saved. The host therefore treats disconnection as something done at conversation boundaries, not on each turn.

**Adding tools without breaking the cache.** Two options exist. Newly discovered definitions can be appended after the cache breakpoint, leaving the order of the `tools` array untouched. Or all calls can pass through a single stable `call_tool({name, args})` meta-tool, in which case the array never changes.